**Q: If I upload a spreadsheet to Claude, do I only get an explanation in chat? I assumed it couldn't write anything into the file.**

You can get both. Claude reads the formulas in the uploaded spreadsheet along with whatever documentation is already there, such as a Legend tab or existing cell comments, and explains what it finds. Claude can also annotate the spreadsheet itself. It adds cell comments that walk through complex formulas, record assumptions, and flag logic that was unclear before. The result is an explanation plus a marked-up file you can consult later. File creation needs to be enabled in Claude's settings for Claude to produce an extended version of the file with working formulas.